Only 300 repositories are in the request, yet a private equity firm's platform engineer is told it's too many. They come from dozens of portfolio companies, each with a separate GitHub account.

The Claude Tag API (beta, Claude Enterprise organizations only) uses `repository_limit_exceeded` (`400`) for more than the 1000-entry cap on a list. Its other message reads:

```text
the bundle would hold access in more GitHub accounts, or to more repositories in one, than a bundle can
```

A short list can therefore fail by spanning too many accounts or reaching too many repositories in one account. The engineer needs to send a list within those Bundle limits. If the message had been about the 1000 entries instead, it would note that `owner/*` in `repositories`, the write access list, grants a whole GitHub organization.